**Do I have to download everything from the Claude Science app first and then upload it to Claude?**

No download is needed to move your work. You add it directly at claude.ai/move-claude-science. Downloading from the standalone Claude Science app makes sense in two cases: you can't add your work at that page, or you want your own copies of things, such as older versions of files.

Organizations with HIPAA compliance enabled have one more reason. Their skills and Specialists don't come over to Claude, so members should download or copy them.

Downloading requires access to the standalone app, which ended on December 16, 2026 (January 8, 2027 for Enterprise). Without access, you can still copy your files and read your chats outside the app.